The `auto_raise` field on a Claude Enterprise member's per-user `SpendLimit` reacts to later writes in two ways. Setting the limit to a different amount before Anthropic's revert, either through the Spend Limits API or in claude.ai, ends the automatic raise for good: the field becomes `null` and the limit is not reverted, even if a later write sets the raised amount again. Setting the same amount leaves the raise in place, and the limit still reverts. An automatic approval in a later period can start a new raise on the same limit.